The Prisma plugin for Claude Code is operated through natural language prompts once it has been installed. Its marketplace listing offers examples of how users address their Postgres databases. One is "Set up this project with a new database in us-east-1", and another is "Check my migration status and create a new user preferences table". The listing also gives "Create a new database from the most recent backup" and "Open Prisma Studio and show me the data in my users table".